`inferenceBedrockBaseUrl`, `inferenceBedrockSsoStartUrl`, `inferenceBedrockSsoRegion` and `inferenceBedrockSsoAccountId` are consent-required keys in Claude Desktop on 3P. When a bootstrap server, which returns configuration to the app, delivers a value for one of them, the value applies only after the user approves it. Approval is skipped if machine-scoped device management set that server's address, and the `trustBootstrapDelivery` key overrides this default. Values set in an MDM profile, the local configuration file or the Enterprise Admin Console need no approval.